`BetaScreenshotResult` is the return type of two tools, `screenshot` and `zoom`, in a computer toolset driver for the Anthropic Python SDK (a subclass of the beta class `BetaAbstractComputerToolset20260801`). The `cursor_position` tool has its own type, `BetaComputerCursorPositionResult`. All remaining tools return either nothing or one line of text for the model. In these driver methods, `self.backend` reaches the desktop.

```py
def screenshot(self, context: BetaToolsetCallContext, input: BetaComputerScreenshotInput) -> BetaScreenshotResult:
    return BetaScreenshotResult(data=self.backend.png_base64())

def left_click(self, context: BetaToolsetCallContext, input: BetaComputerLeftClickInput) -> None:
    self.backend.click(input.coordinate, input.text)
```